**Q: Our team tracks plugins in an internal catalog, and I'd love to keep the catalog ID right in the Claude Code plugin's manifest. Where can custom data go?**

Use the `metadata` field in `.claude-plugin/plugin.json`. It's a free-form object set aside for the plugin author's own data, and catalog or entitlement fields are typical contents. You pick the keys:

```json
{
  "name": "deploy-tools",
  "metadata": { "catalogId": "cat-123" }
}
```

Claude Code doesn't read `metadata`. An entitlement value stored there is therefore only a record for your own tooling, and Claude Code won't act on it or on anything else in the object.